A freelance developer keeps every command-line tool on her Mac under one package manager and would like to handle her C# tooling for Claude Code the same way. She wonders whether she has to make an exception for the language server.

She does not. The csharp-lsp plugin for Claude Code, which provides code intelligence and diagnostics for C#, uses the csharp-ls language server, and on macOS that server can be installed through Homebrew:

```bash
brew install csharp-ls
```

This is the alternative route. The plugin's README labels it for macOS and gives the "recommended" label to the other method, `dotnet tool install --global csharp-ls`. The README's requirement of .NET SDK 6.0 or later is listed separately from the two installation methods.